"What does a halfway report actually look like on the wire?" The question comes from an engineer wiring Claude into a pull request reviewer whose test job runs for minutes and has just hit its first failure.

With async tools on the Claude Messages API, where a slow call is answered at once with `status: "running"` and completed later, a progress update is one more `tool_result` block:

```json
{
  "type": "tool_result",
  "tool_use_id": "toolu_01",
  "content": "Job 12: 120 of 228 tests done so far. FAILED test_login",
  "status": "running"
}
```

The `tool_use_id` is the ID of the original call. The `content` names the job, shows that it is unfinished, and reports the new failure. The `status` keeps the call open. The block goes in the next `user` message, ahead of any text, and async tools need no beta header of their own.